If a team's use of Claude Code depends on one enthusiastic engineer, it can fade as soon as that engineer gets busy with something else. Shared routines are sturdier and go on building by themselves. A weekly thread or a channel devoted to the tool is enough, provided the habits stay few, light and recurring. Establishing them is the behavior that the Claude Code champion kit, the Claude Help Center's guide to team adoption, labels "grow the circle".